Which official tool should a PHP backend use to send requests to the Claude Messages API? The rule is to match the language: PHP code uses Anthropic's PHP client SDK, because the general-purpose Messages API clients are the client SDKs. The same answer applies to programs in Ruby, Java, Go, C#, TypeScript, and Python. Rust has a client SDK as well, with the caveat that it is still a beta release.